`AnthropicVertex` and `AnthropicGoogleCloud` name the SDK clients for two different offerings: the first for Claude Models on Google Cloud (Google managed), the second for Claude Models on Google Cloud (Anthropic managed). Python uses those names, and these languages have their own equivalents:

| Language | Google managed | Anthropic managed |
| --- | --- | --- |
| C# | `AnthropicVertexClient` | `AnthropicGoogleCloudClient` |
| Go | `vertex.WithGoogleAuth()` | `googlecloud.NewClient()` |
| Java | `VertexBackend` | `GoogleCloudBackend` |
| PHP | `Anthropic\Vertex\Client` | `Anthropic\GoogleCloud\Client` |
| Ruby | `Anthropic::VertexClient` | `Anthropic::GoogleCloudClient` |
| Rust | `vertex::Client` | `google_cloud::Client` |